For the `fallbacks` field, a message thread on the Claude API holds the field's presence constant and leaves its value free. Message threads are a beta Messages API feature (header `message-threads-2026-08-12` on every request) that stores a conversation on the server so later requests carry only new messages. If the create request includes server-side `fallbacks`, every continue request must include it too; if the create request omits it, no continue request may introduce it. A different value on a later request is accepted. Breaking the presence rule in either direction returns a 400 with error code `thread_fingerprint_mismatch`.